# A Reply to a Colleague Asking How Claude Calls Tools from C#

Hi Marta,

You asked whether we have to write the tool loop ourselves. Here is what Anthropic's official C# SDK gives us.

Tool use runs over the Messages API. On the non-beta path, `client.Messages.*`, we describe tools with the `Tool*` definition classes from `Anthropic.Models.Messages`. The same namespace has `ToolUseBlock` and `ToolResultBlockParam`, the two types we would handle in a loop of our own. If a request has to go through `client.Beta.Messages.*`, the definition classes change to the `BetaTool*` family in `Anthropic.Models.Beta.Messages`, so keep each family with its own client path.

To skip the hand-written loop, there is `BetaToolRunner`, which runs tool execution loops automatically. It is a beta helper, and it is not in either of the model namespaces:

```csharp
using Anthropic.Models.Messages;  // Tool*, ToolUseBlock, ToolResultBlockParam
using Anthropic.Helpers.Beta;     // BetaToolRunner (beta)
```

Since your service is already built on Microsoft.Extensions.AI, a third route may suit you best. The SDK supports `IChatClient` integration, and that integration includes function invocation. You also mentioned Managed Agents: the C# SDK supports it, with the caveat that the support is in beta.

My suggestion depends on how you feel about beta components. If a beta helper is acceptable, try `BetaToolRunner` for the prototype. If you want to stay on non-beta types, write the loop around `ToolUseBlock` and `ToolResultBlockParam`. If keeping your existing abstraction matters most, look at `IChatClient` first.

Jonas